# How to send Claude a note from a Claude Code permission prompt

A permission prompt in Claude Code shows the action that Claude is about to take and then lists your choices. In Manual mode, a Bash prompt for `npm test` looks like this in outline:

```text
Do you want to proceed?
  Yes
  Yes, and don't ask again for: npm test *
  Yes, and switch to auto mode
  No
```

The third choice doesn't appear on every prompt. To attach a comment to a single approval or denial, follow these steps.

1. Move to **Yes** or **No**. The options that save a rule or allow the action for the rest of the session don't accept a comment.
2. Press `Tab` to open the comment field. It is available on most prompts, including Bash, PowerShell, file, and MCP tool prompts, but not on WebFetch or browser prompts.
3. Type your note.
4. Press `Enter` to submit the answer together with the note. An empty field submits the answer with no comment.

Pressing `Tab` inside the field closes it without answering. If you still want the typed text sent, press `Tab` again before you answer. On a file prompt such as Edit or Write, `Shift+Tab` closes the field the same way. Before v2.1.235, that key approved the action for the rest of the session and discarded the comment.

Delivery depends on the answer. With **Yes**, Claude Code runs the action first and passes your comment to Claude after the result. With **No**, the comment becomes the reason for the denial and Claude keeps working. Choosing **No** with no comment on a prompt from the main conversation stops the turn.